For a command-line study helper written in Ruby, the goal is simple: show the student what the agent says, and leave out the tool activity and status changes around it.

Claude Managed Agents reports a session's activity as a stream of typed events, and the agent's text output arrives in those of type `:"agent.message"`. Each such event has a `content` list of blocks, and the words are in each block's `text`. With the Ruby SDK's `client.beta` methods, the helper iterates over the blocks and prints them:

```ruby
stream = client.beta.sessions.events.stream_events(session.id)
# send the user.message after the stream is open

stream.each do |event|
  case event.type
  in :"agent.message"
    event.content.each { |block| print block.text }
  else
    # ignore other event types
  end
end
```

The leading colon matters, because `event.type` is a Symbol in Ruby.